**Code Review: Files API Upload Helper in Java**

This pull request updates a helper that uploads reports to the Claude Files API through the Anthropic Java SDK. The core of the proposed helper reads as follows.

```java
import com.anthropic.models.files.FileMetadata;
import com.anthropic.models.files.FileUploadParams;
import java.nio.file.Paths;

FileMetadata meta = client.files().upload(
    FileUploadParams.builder()
        .file(Paths.get("/path/to/doc.pdf"))
        .build());
```

**Comment 1: finish removing the old header.** The pull request description says that the shared request setup still sends `files-api-2025-04-14`. That is the beta header from older Files API code. The API has left beta, so please drop it and call `client.files()` without any beta header.

**Comment 2: confirm the dependency version.** Header-free use of `client.files()` needs Java SDK 2.56.0 or later. Check the build file before merging.

**Comment 3: the header also affects expiry reporting.** Files can carry an expiry, which Java code reads with `expiresAt()`. Requests that send `files-api-2025-04-14` receive that value only when an expiry has been set. The Java expiry pattern relies on `client.files()` with no beta header, which is another reason to complete the cleanup.

**Comment 4: the temporary file is unnecessary.** According to the description, the caller generates each report in memory and writes it to disk just to obtain a path. The builder's `file(...)` method takes three kinds of input: a path, an `InputStream` or a `byte[]`. Pass the report's bytes directly and remove the disk write.